The content mapping reference of the pitch-deck skill, kept in Anthropic's anthropics/financial-services repository, sets one formatting principle for competitive landscape slides: the subject company should be visually distinguished from its competitors. It offers four example methods, which are bold text, a different background color, a border, or a position in the rightmost column of the comparison table. One of its verification questions for this slide type asks, "Is the subject company visually distinguished?"